**Is there a way to hook my Google Drive up to Claude? What would it actually let Claude do?**

Yes. The Claude marketplace has a Google Drive listing at claude.com/marketplace/plugins/google-drive, with an "Add to Claude" button on the page. Connecting Google Drive to Claude lets Claude do four broad things: search through your documents, read the contents of files, upload new files, and analyze your data. The listing's tagline sums this up as "Search, read, and upload files instantly." The connection therefore works in both directions. Claude can take information out of Drive by searching and reading, and it can put new files into Drive by uploading them.